**Results first, then the tagged question**

Retrieved documents come before the question when the Claude Cookbook's retrieval-augmented generation tutorial for Pinecone (February 18, 2024, Python, claude-2.1) asks Claude for an answer. After the block of results, the prompt reads "Using the search results provided within the <search_results></search_results> tags, please answer the following question", and the user's question follows between `<question>` and `</question>`. The tags mark which part of the prompt is retrieved material and which part is the question. This prompt is assembled by `create_answer_prompt`, called as shown here:

```python
create_answer_prompt(results_list, USER_QUESTION)
```